**Troubleshooting: an eval result for a Claude app looks too good, or a case never passes**

These entries apply to an eval-driven cost-reduction search, where each arm is one configuration under comparison.

*Symptom: an arm reports a result, and nobody has checked what served it.* Verify serving identity and wiring first. Record the model id from the response, not from the config. Confirm that usage fields are present for each case, and run on an eval surface that reports them. These checks are the wiring receipts, and a result that lacks them is not evidence.

*Symptom: cases count as passed after a second try.* Look for auto-retry scoring that passes a case on either attempt. Disable it before believing any arm.

*Symptom: one case fails in every round, whatever the prompt says.* Suspect the grader, the component that scores each case, and audit it before putting more work into prompt content. Grader audits can move headline numbers as well: in a measured case, re-grading cut a claimed +9-point win to +3.

*Symptom: scores move after an edit to a generated artifact.* If the search tunes something produced by stochastic generation, for example a built index or wiki instead of a fixed prompt, the movement may come from the build itself. Run a no-change rebuild as a control to measure build variance, and judge edits only after that.